**I inherited an agent whose config says `"type": "coordinator"`. My system prompt tells it to start a workflow run for big batches, and it never does. Bad prompt?**

The prompt isn't the obstacle; the type is. In Claude Managed Agents (beta), a `coordinator` agent can do two multiagent things: delegate to subagents that you list, and consult an advisor model. It can't start workflow runs (programs it writes to run many agents in the background and combine their results), and it can't define subagents itself.

Those two abilities come with the `multiagent_20261001` type. The API accepts both types, so your agent is valid as it stands, and you'd move it to gain the extra abilities. On Amazon Bedrock that move isn't possible, because only `coordinator` is accepted there, without advisor models.